**Preparing an operator to file a rate limit increase (Claude Platform on AWS)**

An operator who needs to ask for more capacity from the Claude Console has to hold the Admin role and two IAM permissions. Being able to read the current numbers on the **Rate limits** page proves nothing about those permissions, since viewing is not checked by IAM. Seeing the **Request higher limits** button depends on `ListAccountRateLimitIncreaseRequests`, and submitting the request through it depends on `CreateAccountRateLimitIncreaseRequest`.